**What the history gains on each trip around the loop**

Every pass of a Python Claude API agent with thinking adds one or two entries to `messages`. The first is always the assistant's full content, thinking blocks unchanged. If `response.stop_reason != "tool_use"`, the loop breaks there. When Claude did request tools, a second entry follows: one user message that replies to all `tool_use` blocks in the response, each reply matched to its call through `tool_use_id`. Those replies are `tool_result` blocks.

```python
messages.append({"role": "assistant", "content": response.content})
# for a response with one tool_use block, `block`:
messages.append({"role": "user", "content": [
    {"type": "tool_result", "tool_use_id": block.id,
     "content": "lead time: 4 weeks, minimum order: 200 units"},
]})
```